TreppMCP, Trepp's connector on the Claude marketplace, is being continuously extended, according to Trepp, across all three of its layers: data, knowledge and analytics. The company says new tools plug into the same framework as the existing ones. It tells users that "the workflows you build today carry forward as coverage deepens."